**Attaching and detaching a workspace on a telemetry destination in TypeScript**

Linking a workspace to an organization's telemetry destination, and unlinking it later, both use /v1/organizations/telemetry_destinations/{destination_id}/workspaces/{workspace_id}. POST creates the link and yields a `TelemetryDestinationWorkspace`; DELETE undoes it and yields a `DeletedTelemetryDestinationWorkspace`. Even though the destination ID comes earlier in the URL, the Anthropic TypeScript SDK calls open with the workspace ID. The methods are `add` and `remove` on `client.organization.telemetryDestinations.workspaces`.

```ts
const linked = await client.organization.telemetryDestinations.workspaces.add(workspaceID, { ...params });
const unlinked = await client.organization.telemetryDestinations.workspaces.remove(workspaceID, { ...params });
```